Async tools on Claude Platform run through the Messages API at `/v1/messages`, on supported models. They let an application answer a slow custom tool call immediately and deliver the real outcome later. Two pieces are involved. The application replies to the call with a `tool_result` block that carries this field:

```json
"status": "running"
```

It also declares the wait tool in the request's `tools` array. The wait tool is what Claude calls when it has nothing else to do or say until a result arrives, and the application is responsible for answering it.